Call sheets for a film shoot are drafted by an agent running on Claude Opus 5.6. Between tool calls, the production app drops in the director's ruling as bare text, and the finished sheet sometimes shows no trace of it.

The ruling is sent as a mid-conversation system message in the Claude Messages API, a `role: "system"` entry placed after the `user` message holding the tool results. Claude Opus 5.6 might ignore text like a decision or a handoff note when nothing introduces it, so the message needs an opening line matched to its origin. Text from the application starts with "This app received the following while you were working." The user's own words start with "The user sent the following message while you were working."

```json
{
  "role": "system",
  "content": "This app received the following while you were working. Decision: the beach scene moves to Thursday."
}
```